A membership coordinator at a museum needs statistics from a large export with ID numbers and join dates, and later a formatted report with live totals. Which Python library fits which job? According to the xlsx skill in the excel-demo of the anthropics/claude-agent-sdk-demos repository, pandas is best for data analysis, bulk operations and simple data export, while openpyxl is best for complex formatting, formulas and Excel-specific features. The statistics go to pandas and the report to openpyxl.

For reading with pandas, the skill recommends three options:

```python
import pandas as pd

pd.read_excel('file.xlsx', dtype={'id': str})
pd.read_excel('file.xlsx', usecols=['A', 'C', 'E'])
pd.read_excel('file.xlsx', parse_dates=['date_column'])
```

`dtype={'id': str}` fixes the type to avoid inference issues, here keeping IDs as text. `usecols` reads only specific columns of a large file, and `parse_dates` handles date columns properly.